The model picker in Claude Desktop gained model descriptions from the gateway in v1.49585.0 (2026-09-08). For third-party (3P) deployments that discover their models from the gateway, the picker began showing the description that the gateway provides for each model. The addition was stated only for deployments that use gateway model discovery.